Friday's pitch is close, and the only engineer at a secondhand bookstore chain has not written a line of the book-appraisal assistant she promised. She would rather learn whether the idea works before setting up a project. The Claude Console fits that order of work. Its visual interface for Claude Managed Agents lets her create an agent, configure it and test it interactively with no code. She picks a model, writes the system prompt, adds tools, skills or remote MCP servers, and tries the result in the inline session runner, which starts a test session on the same page. Code comes last: when the agent works as expected, she copies its agent ID and the environment ID and references them when her code creates sessions through the API. The Console agent builder is in beta on every model, and Managed Agents requires the `managed-agents-2026-04-01` beta header.